Implementing Claude tool use, as taught in the Claude with Amazon Bedrock course from Claude Academy, often starts with writing the tool function, the server code that fetches external data for Claude. Developers then create a JSON schema specification, handle the ToolUse and ToolResult parts, and include the schema with the request. This build order differs from the order of execution, in which the JSON schema comes first, followed by the ToolUse part, the tool function and the ToolResult part.